A note saved from Claude Code can be recalled from Claude, or from another AI assistant on the same team, when each of them is connected to one shared memory. The arrangement that allows this is a single hosted server, reached over MCP by every assistant the team uses. KoalaFix, a connector in the Claude marketplace, is the product that provides this server and the shared memory behind it.